The `write-query` skill in Anthropic's Data Analyst plugin lists four situations in which it should be used. The first is translating a natural-language data need into SQL. The second is building a query with several CTEs (the named steps written in a WITH clause) along with joins and aggregations. The third is optimizing a query against a large partitioned table. The fourth is getting dialect-specific syntax for Snowflake, BigQuery, Postgres and other databases.